A consultant builds a demo graph database for each client engagement. He needs one ready on Monday, wants it stopped over a long weekend, brought back for the presentation, and removed when the contract ends. He asks whether Claude can handle that whole lifecycle.

The Ultipa plugin in the Claude marketplace, a Model Context Protocol (MCP) server, includes tools for creating and operating instances, meaning individual running databases. His schedule maps onto them:

- `create_instance` for Monday's setup and `rename_instance` to label it for the client
- `pause_instance` before the weekend and `resume_instance` for the presentation
- `restart_instance` and `upgrade_version` for upkeep along the way
- `delete_instance` when the work ends

An eighth tool, `wait_for_instance_status`, is for waiting until an instance reaches a given status, such as after he asks for it to be created or resumed.